**MCP tool returns audio, agent gets an error**

*My MCP tool ran fine and returned an audio block, yet the Managed Agents session shows an error. The tool is wrapped as a custom tool on my self-hosted worker. Bug?*

This is the defined behavior. In Claude Managed Agents (beta), the worker has to post the MCP server's response as a custom tool result, the `user.custom_tool_result` event. Some kinds of MCP content have no counterpart in a tool result, and those surface as an error. Audio blocks are one such kind, and resource links are another.

An error from a wrapped tool can therefore mean either that the server reported a failure or that it returned content with no tool result equivalent. Check what the tool returned when the server itself shows a successful call.